The Claude Academy course "Building effective human-agent teams (beta)" opens with conceptual material. Its outline includes "The shift to multiplayer", "Why multiplayer AI matters", "What makes an agent a teammate", "How is a multiplayer agent different from traditional AI tools?" and "What a strong human-agent team looks like". These topics run from the case for multiplayer AI to a picture of a strong team made up of humans and agents. The course is labeled beta.